**Building a searchable list of community legal skills**

Searching for community legal skills requires an index of what each watched registry contains, and registries come in two kinds. A marketplace-style registry already has an index, so that index is what gets fetched. GitHub repos are read through their `skills/` directory listing together with the name and description from each `SKILL.md` file's frontmatter (its metadata header). Claude receives these instructions as Step 1 of the `registry-browser` skill in the Legal Builder Hub plugin, published in anthropics/claude-for-legal.